An archived MCP tunnel stays archived: Claude Platform makes the action permanent. MCP tunnels, now in research preview, route traffic to MCP servers in a private network, and archiving one immediately ends its ability to accept connections. Because there is no undo, **Archive** in the Claude Console fits a tunnel whose service life is over. It is the wrong tool for a tunnel that you intend to use again after a short break.